Two colleagues want the same deck reviewed. One works inside PowerPoint all day, while the other has only the file and a chat window, and both worry that a reviewer might change their slides. The ib-check-deck skill, from the Pitch Agent plugin in Anthropic's anthropics/financial-services repository, serves both of them. In the PowerPoint add-in it reads from the live open deck, and in chat it reads from the uploaded `.pptx` file. The skill tells Claude to identify which environment it is in before starting. Neither colleague's slides are altered, because the skill is read-and-report only and makes no edits. That is also why the workflow is identical in the two environments.